The next-steps decision tree is how the legal-clinic memo skill in Anthropic's claude-for-legal repository tells Claude to end its work. The tree is defined under `## Outputs` in CLAUDE.md, the plugin's configuration file, and Claude is to customize its options to what the skill just produced. Five default branches exist: draft the X, escalate, get more facts, watch and wait, and something else. The skill calls them "a starting point, not a lock-in" and states, "The tree is the output; the lawyer picks."